**Seeding sessions from another path, or not at all**

Sometimes the host's `~/.claude/` isn't what sessions should start from, or the operator wants no host configuration copied into them. A Claude Code self-hosted runner (public beta, Team and Enterprise plans) handles both cases with one setting. A different path makes that location the seed for each session's config directory, while an empty directory turns seeding off. The environment variable that takes this path is `SELF_HOSTED_RUNNER_HOST_CONFIG_DIR`.